**Reference card: Compliance Access Key scopes for Security posture**

Security posture compares a Claude Enterprise organization's Claude settings with Anthropic's recommended controls, and people record attestations (statements of how the organization stands on a control) on its page in claude.ai. The Compliance API offers two read paths: the Activity Feed for changes, and the results endpoint for current results. The scopes on a Compliance Access Key decide which path it opens.

| Scopes on the key | Feed activities | Results endpoint | User ID in `attested_by` |
| --- | --- | --- | --- |
| `read:compliance_activities` | Yes | No | No |
| `read:compliance_org_data` | No | Yes | No |
| `read:compliance_org_data` and `read:compliance_user_data` | No | Yes | Yes |
| `read:org_audit` | Yes | Yes | Yes |

Three notes apply to the table.

First, feed access includes identity. A key that covers the organization and can read these activities sees, for each one a person caused, that person's user ID, their email address at the time, and the request's IP address and user agent. This stays true after the person has left or their account has been deleted.

Second, `attested_by` belongs to the endpoint's response and is not always returned. Where it is, an eligible key can read it for older attestations too, including those made before you had access.

Third, all of these values are personal data, and whatever you copy into your own systems lasts longer than the person's membership. Tell the people who attest before collection begins.

A dashboard that shows only ratings can therefore run on `read:compliance_org_data` alone, while `read:org_audit` is the one scope that opens both paths.